**My understanding is that the Ashby plugin for Claude is read-only, so it can answer questions but can't change anything. Correct?**

That's mistaken. Reading is part of it: with Ashby connected, you can ask Claude questions and dig into your hiring data. But the plugin's Claude marketplace listing also says you can take action directly from the conversation, and it gives three examples, which are adding notes, moving stages and sending emails. A recruiter reviewing a candidate could therefore ask about the application and then have a note added or the stage changed in the same chat. According to the listing, those actions respect the permissions you already have in Ashby.